An investor reviewing an account management startup asks where its unusual design, a set of specialist helpers working under one system, came from. In Ambral's case, the idea came from the way the product was being written. CTO Jack Stettner used Claude Code subagents in his own development, for example to research multiple areas of the codebase in parallel, and their results persuaded him to reuse the pattern. Anthropic's November 2025 article on three YC startups quotes him: "I think how well Claude Code subagents were doing and helping me do development is what inspired me to basically want to take those same sub-agents and use it for the research engine in the product itself." He built that research engine with the Claude Agent SDK, assigning a dedicated sub-agent to each type of data.